**Diagnosing a failed Zoom co-browsing session from its code**

Codes 1006, 1008, 1009 and 1010 point to a PIN code problem in a Zoom co-browsing session. A session limit is the cause behind 1002, 1004, 1012, 1013 and 1015; for instance, 1013 is `SESSION_AGENT_COUNT_LIMIT`, tied to the cap of 5 agents per session. Failures to start or join a session show up as 1001, 1011 or 1016. This grouping of Zoom Cobrowse SDK session errors is given by the `zoom-cobrowse-sdk` skill in the partner-built Zoom plugin (anthropics/knowledge-work-plugins on GitHub).